A developer building a bookkeeping agent wants one model name in the configuration file. He has kept a second entry for an older model only because he assumed that an early-access feature he is experimenting with would lag behind new launches.

The feature is Dreams, and it did not lag in this case. On November 9, 2026, the day Claude Fable 5.2 (`claude-fable-5-2`) launched, Dreams added Claude Fable 5.2 to its supported models. The bookkeeping agent's main work and its Dreams experiments could both use that model.

Two limits applied. Dreams was in research preview at the time. The announcement also named only Claude Fable 5.2 and did not mention Claude Mythos 5.2, which launched the same day. For any other model, the supported models list for Dreams is the place to check.